**I've been hanging around MCP working group meetings for a bit and really enjoy it. How do I take on more responsibility, and how do I figure out who actually makes the calls?**

Those are two questions, and the Model Context Protocol (MCP) project answers them in two documents. For growing your own role, read the Contributor Ladder, which is the guide for contributors who want a bigger one. Its Member role, for example, lists the requirements for membership and who sponsors a new member. That role matters because only members of the `modelcontextprotocol` GitHub organization can open pull requests on the specification repository. For decision-making, read Governance, which covers who decides what in the MCP project. In short, the Contributor Ladder is about your path, and Governance is about where authority sits.